# MCP tasks in Claude Code: long jobs that the server runs

Some tools reached through the Model Context Protocol (MCP) do work that takes a long time, such as exporting a report or running a build. An MCP server can run such a job itself through the MCP tasks extension, and Claude Code calls the job an **MCP task**. The feature needs Claude Code v2.1.304 or later.

## How the call behaves

When a tool call in the main conversation turns into a task, it returns as soon as the server accepts the job. Claude can then carry on with other work, unless you have made Claude wait for the result. While the job runs, Claude Code follows it by checking its status, and the footer carries a count such as `1 MCP task`.

The end of the job is marked by a transcript line of this form:

```text
MCP task <server task id> (<server>/<tool>) completed.
```

At that point, ask Claude for the result. Subagents are handled differently: if a subagent's call becomes a task in a terminal session, the subagent waits until the result is available.

## Which servers can start one

Outside the cloud, the server has to meet three requirements. It supports tasks, it is an HTTP, stdio or claude.ai connector server, and it is connected on MCP protocol revision 2026-07-28. Further conditions apply to the kind of session and to where the call comes from.

Meeting every condition makes a task possible but doesn't guarantee one. The server chooses, call by call, whether to start a task.